A person who wants Claude to read from every source listed in the Open Targets Platform documentation, rather than a subset of them, can get that coverage from one integration. Access runs through the Platform's GraphQL API and is limited to reading, with no ability to change data. This read-only route is the Open Targets connector for Claude.